`{"injection_location": {"body": true}}` is the update that turns on body substitution for an `environment_variable` vault credential in Claude Managed Agents (beta). It is needed when a header-only credential, such as one created in the Claude Console, serves a client that sends its secret in the request body. A form-encoded token request is a typical case. Without the update, the opaque placeholder travels to the service literally, and the service answers with its own authentication error.

```json
{"injection_location": {"body": true}}
```